**Q: I hold several patents. Am I right that the Claude for Legal CLA licenses only the claims my contribution touches, and not my whole portfolio?**

Yes, the grant is limited in that way. Section 3, Grant of Patent License, of the Claude for Legal Individual Contributor License Agreement v2.2 applies only to patent claims that are licensable by you and necessarily infringed by your Contribution alone or by its combination with the Work to which it was submitted. "Work" means the products Anthropic, PBC owns or manages. For those claims, Anthropic and recipients of software it distributes receive a perpetual, worldwide, non-exclusive, no-charge, royalty-free patent license to make, have made, use, offer to sell, sell, import, and otherwise transfer the Work. It is irrevocable except as section 3 itself states.